Checking only for the word `MATCH` can miss a broken conversation. When the Python script `prefix_diff.py` compares two consecutive Claude API requests for preserved thinking, on a model such as Claude Sonnet 5.5, it leaves `thinking` blocks out of the `MATCH`/`MISMATCH` content comparison. Problems with those blocks surface on a different line marked `!`, which counts in the exit status and signals a break, not a warning. The script prints that chain line as `CHAIN-BREAK`.